A general counsel at a software company hears that a long-running case has ended, and managers are asking when they can finally clear out old files.

The `--release` mode of the `/legal-hold` skill in Anthropic's claude-for-legal litigation-legal plugin closes a legal hold, usually at matter close. First, it calls for confirming that the matter is truly over on three points: it is not on appeal, it is not likely to reopen, and the statute of limitations has passed on related claims.

The check matters because once a hold is released, custodians, the employees who were preserving material, may begin deleting it. Releasing at the wrong time creates spoliation exposure. If an appeal is pending or a related claim is still within its limitations period, the matter does not meet the test, and the managers keep their files.